Staff at a translation agency use an internal glossary tool with Claude login, and the agency now wants outside translators to register through its connector. The developer worries about locking colleagues out during the change.

The control is **Who can link**, on the OAuth app's **Settings** tab in the Claude Console, and it determines who can sign in during setup for connector sign-up (beta). If it reads **Limited to your organization**, the app has to be opened to other people to go ahead. Opening it can stop members who aren't test users from signing in until Anthropic approves it, so the worry is justified and colleagues should know beforehand. If the setting reads **Test users only**, the step is to add the test users who will sign in.